At `budget_reached`, a Claude Managed Agents session (beta `managed-agents-2026-04-01`) has paused its work at its hard spend cap. A budget update that the API accepts resumes that work. To be accepted, the new cap must be higher than the list cost that the session has consumed. The request below moves the cap to $40.00, written in cents as `"4000"`.

```bash
curl -X POST https://api.anthropic.com/v1/sessions/$SESSION_ID \
  -H "Content-Type: application/json" \
  -H "x-api-key: $ANTHROPIC_API_KEY" \
  -H "anthropic-version: 2026-10-21" \
  -H "anthropic-beta: managed-agents-2026-04-01" \
  -d '{ "budget": { "type": "limit", "max_list_cost": { "amount": "4000", "currency": "USD" } } }'
```